**What comes before the numbers on an export-based page**

Before showing any numbers, a Claude for Manufacturing page built from exported data lists where its data came from, when each feed last refreshed, and what window each one covers. The list is a table headed "Sources" whose columns are Source, Last refreshed, Covers and Status:

```html
<h2>Sources</h2>
<thead><tr><th>Source</th><th>Last refreshed</th><th>Covers</th><th>Status</th></tr></thead>
```

The requirement follows `absent-is-not-zero.md`. The plugin's artifact style guide names this component the freshness banner and singles it out as the only one that cannot be treated as optional.